To record who submitted feedback about the TRES Finance plugin for Claude Code, the name and email are taken from the user's git config (`git config user.name && git config user.email`) and passed as `agent_name` and `agent_email`. Without git config, the fallback is the system username with an empty email. Four other arguments accompany them: `headline`, `description`, `conversation` and `tags`. All six go to the TRES MCP tool `save_ai_conversation_feedback` in Step 5 of the `tres-request-skill-update` skill.